Research, meeting preparation and documentation occupy financial advisors' time and keep them from client-facing work. To help with those tasks, Anthropic released a set of connectors to advisors' tools, together with skills for specific advisor workflows, and announced it in an article first published on September 14, 2026. An advisor plugin bundling skills and connectors could be installed from that date. Because the article was later revised to add more connectors from Anthropic's partners, its current connector list is longer than the original one. The product is called Claude for Financial Advisors.